Prompting techniques for output consistency on Claude Platform include defining an exact format, giving examples and grounding answers in retrieval. They are the better option than structured outputs, the feature for JSON that follows a schema, in one stated situation: the developer needs more flexibility than a schema allows. Outside that situation, schema-following JSON belongs with structured outputs on models that support it.